**Meeting notes: a gallery guide built on the Claude API**

*Present: curator, developer.*

**Item 1: label text.** The curator keeps wall labels and catalog essays as plain text and asked whether they must be converted to PDF. The developer said no: the Messages API added support for plain text documents on January 23, 2025, and for custom content documents on the same date.

**Item 2: showing where an answer comes from.** Visitors should be able to tell which essay supports a statement about a painting. The developer proposed citations, the capability launched in the Claude API on January 23, 2025, that lets Claude provide attribution for information.

**Item 3: cost and speed.** Every visitor question will be sent with the same long guide instructions. The developer suggested prompt caching, which caches prompt content and reuses it. In December 2024 it was described as lowering costs by up to 90 percent and latency by up to 80 percent. The curator asked whether those savings were guaranteed. They are maximums, the developer answered, and cache read pricing differs by model. The developer also noted the update of January 15, 2025: after a cache breakpoint is set in the prompt, the API automatically reads from the longest previously cached prefix.

**Item 4: opening-hours lookup.** The guide needs a tool that fetches today's hours. The curator wants to see it tried before app code is written. The Console Workbench gained support for tool use on November 20, 2024, so the developer will start there.

**Actions.** The curator exports the essays as plain text. The developer drafts the instructions and the hours tool.